Fiona Fung, Director of Engineering for Claude Code and Claude Cowork, told a story at Code w/ Claude SF 2026 about a team she was once on. It held an expensive weekly review with a large number of people in a meeting room. She noticed that everyone stayed on their laptops except when it was their turn to give a status report. She asked, "Why are we having this meeting again? It seems like an expensive use of our time." By her account, that single question made everyone realize the meeting wasn't needed, and the team canceled it.